**Order of work for an AI-native MVP**

Several recommendations in Anthropic's "The Founder's Playbook: Building an AI-Native Startup" are tied to a particular moment in building a minimum viable product (MVP). Arranged by timing, they form this sequence.

**Before opening Claude Code.** The founder tells Claude three things about the product: the core problem it solves, the users it serves, and the scale realistically expected in the next six months. Claude is then asked to help set out the MVP's architectural principles, the dependencies to avoid and the tradeoffs consciously accepted. The output is saved as CLAUDE.md file(s), which the guide calls the build's first artifact and the one on which every later session depends.

**Before building begins.** The founder writes a scope definition, the guide's antidote to scope creep. It records what the product does, what it deliberately leaves out, and which specific evidence from real users would justify an addition. A later feature idea is then judged on whether a critical mass of users have said they can't get value without it, in place of the question "should we build this?"

**During each session.** CLAUDE.md markdown files act as project-level instructions for Claude Code. The Agent SDK automatically reads their project-specific context and instructions when it runs in a directory, and the guide says that functionally they are persistent "memory" for the project.

**Before any user touches the product.** A security review takes place. The guide calls it the minimum responsible threshold for releasing an MVP, because a live product means real data, real exposure and real consequences if something goes wrong. It adds that the neglect predates AI-native projects: bootstrapped startups in every era often delayed security until late in the build.